**Typing single values by hand**

Tomás is a contractor writing his first registry policy for a law office that runs Claude Desktop on third-party (3P). He has a list of settings with types beside them and is guessing how each should look.

In a macOS profile or a Windows registry policy, each single value can be written as a string, in a form set by the key's documented type:

- **string**: plain text, such as `vertex`.
- **enum** (a fixed set of choices): one of the values that the key's entry in the configuration reference lists, as plain text, such as `gateway`.
- **boolean**: `"true"` or `"false"`, or `1` / `0`.
- **integer**: a decimal string, such as `"3600"`.
- **number**: a decimal string, such as `"0.85"`.

Before typing an enum, Tomás should look up the key's entry, since he has to pick from the values listed there.